Computer access and Require trusted devices are Claude Team settings in Organization settings > Capabilities. Both concern computers that users link through Claude Desktop in the unified Claude experience. When Computer access is off, web, mobile, and scheduled tasks can't use a user's linked computer. Require trusted devices makes users verify each new device before it can connect to Claude on their computer remotely.